**Four beliefs about Claude API cache pre-warming, checked**

Prompt caching on the Claude API reuses a stored prompt prefix, up to a `cache_control` breakpoint, when a later request begins with exactly the same bytes. A pre-warm is a request sent ahead of real traffic to write that entry. Several assumptions about it turn out to be wrong.

*"A warm-up has to ask for at least one token."* It does not. The current method sends `max_tokens: 0`, which runs prefill, writes the cache and bills no output tokens. It supersedes the earlier `max_tokens: 1` workaround, which returned a single-token reply that the caller discarded. The normal cache-write charge still applies.

*"A pre-warmed entry stays until someone uses it."* An entry written this way expires under the ordinary TTL (time to live), like any other. On the default cache, a quiet period with no real requests needs a fresh warm-up at least every 5 minutes, or the entry lapses.

*"Only the system prompt and tools have to match."* Thinking and effort settings are also rendered into the prompt, so they take part in matching. A warm-up sent with `effort` set to one value while production uses another can pay for an entry that production requests never read.

*"Pre-warming is useless for extended thinking."* That overstates the case. Extended thinking is `thinking.type: "enabled"`, accepted only on Claude 4.6 and earlier models and on Claude Mythos Preview, and a `max_tokens: 0` request rejects it, so the settings cannot be made identical. Whether the warm-up helps anyway depends on where the model places the thinking configuration in the rendered prompt, and that position is not documented per model. The result can go either way, and `cache_read_input_tokens` on the first real request shows which.